**Q: I'm new to the Zoom plugin for Claude. Where does it list the OAuth permissions for Zoom Rooms signage and background images, and what do they look like?**

They are in the granular OAuth scopes reference of the plugin's oauth skill, at `partner-built/zoom-plugin/skills/oauth/references/granular-scopes.md` in the anthropics/knowledge-work-plugins repository. Under the heading Zoom Rooms Content, a table pairs each Digital Signage library endpoint and each Zoom Rooms background image library endpoint with its granular scope. Every scope in that table begins with `zoom_rooms:` and has four colon-separated parts:

```
zoom_rooms:<action>:<resource>:<admin|master>
```

For example, "List Digital Signage library playlists" maps to `zoom_rooms:read:digital_signage_library_playlists:admin`, where `read` is the action, `digital_signage_library_playlists` is the resource and `admin` is the suffix.